**How to Review Your Slack Skills with the Claude Tag Skills View**

The Skills view is a beta part of Claude Tag analytics that reports on the skills attached in your organization's Slack channels. These steps cover opening it and acting on what it shows.

1. **Confirm your access.** If you can view your organization's Analytics dashboard, you can open the Skills view. It is available to anyone with that access.

2. **Open the view.** There are two routes. You can find the Skills view in Analytics, or you can reach it through the Usage links in admin settings.

3. **Read the Skill health table.** This table lists runs and uses three statuses: Active, Rarely used and Unused.

4. **Compare use with spend.** Skill use and spend sit side by side. Anthropic describes the purpose as letting you see "which skills are earning their place in your spend."

5. **Take off the skills that aren't earning their place.** Anthropic presents removal as the follow-up to the review: once the view shows which skills are not earning their place, you can take them off.

6. **Allow for the refresh schedule.** The Skills view refreshes once a day, so the figures you read come from the latest daily refresh. Keep that timing in mind when you check for recent activity.